**I found my cheapest Claude API configuration that passes every test. Done forever?**

Done for now. Cost optimization on the Claude API is iterative, and the frontier you landed on will move. That frontier is the set of best available tradeoffs between cost and quality, also called the Pareto frontier. Three things shift it: your workload changes, new models ship, and your eval set (the test cases you measure quality against) grows to cover the edge cases that production sends you. A configuration that passes today's cases has only been measured against those cases, that workload and the models available at the time. The Claude Cookbook guide "Cost Optimization on the Claude API" advises rerunning your comparison of configurations when any of these moves.